Shell commands in Claude Desktop's Chat and Cowork gained a longer run time on 2026-11-17, when v6.6395.0 raised the ceiling to 600 seconds. Earlier versions cut them off at roughly 3 minutes if no timeout was configured. An administrator could shorten the new limit, since a configured value took over whenever it was below 600. That value came from `mcpToolTimeoutSec`.